The Ex Parte connector for Claude, a marketplace plugin for U.S. patent-litigation research, includes a `find` tool and nine tools whose names start with `get_`. Seven of those name a record or profile: `get_case`, `get_patent`, `get_reexam`, `get_party`, `get_attorney`, `get_firm` and `get_judge`. The other two name statistics: `get_reexam_statistics` and `get_ptab_institution_statistics`.